Halfway through a refactor on his Linux workstation, Kwame decided that Claude had taken a wrong turn and rolled the session back to an earlier point. Most files returned to their earlier state, but a few were listed as skipped and still held the newer contents.

He had used `/rewind`, the Claude Code command that rolls back messages and files, and he had the sandbox turned on. Claude Code 2.1.326 (November 16, 2026) changed `/rewind` on macOS, Linux and WSL so that, when the sandbox is on, it leaves some files untouched and reports them as skipped.

The report tells Kwame where to look. A file marked as skipped was not rewound, so he should read the list after each rewind and decide for himself whether those files need restoring.